**Getting more scopes after an MCP server refuses a valid token**

Suppose that an MCP client holds a good access token, but the token doesn't cover the `mcp:tools` scope that a request needs. The Model Context Protocol server should refuse with `403 Forbidden` and a header such as `WWW-Authenticate: Bearer error="insufficient_scope", scope="mcp:tools", resource_metadata="https://your-server.com/.well-known/oauth-protected-resource/mcp"`.

The client's remedy is to authorize again, requesting its previous scopes together with the ones named in that header, while keeping the number of retries limited. This procedure is called the step-up authorization flow.